**Five misconceptions about customer-managed encryption keys on Claude Enterprise**

CMEK, short for customer-managed encryption keys, lets a Claude Enterprise organization encrypt covered data with its own key. These five beliefs about it are mistaken.

**"Older data moves under our key at setup."** Data written before the key takes effect remains encrypted with Anthropic's key. Search indexes built earlier stay there until the content is updated or deleted, and revoking your key doesn't lock that indexed content.

**"Only desktop chats are covered."** Chats in the unified Claude experience, which combines chat and Cowork, are encrypted with your key on the web, in the mobile apps, and in Claude Desktop. Its scheduled tasks are covered too: the name, the instructions, and the content of runs.

**"Everything called Claude Design is covered."** Claude Design content in conversations and the **Artifacts** tab is under your key, as is content from Claude Docs, Claude Sheets, Claude Slides, Claude Data, Claude Motion, Claude Whiteboards, and design systems (beta). The standalone app at claude.ai/design is retired, and its data might not be encrypted under your key.

**"Personal instructions belong to the organization's key."** The **Instructions for Claude** section of Personal preferences and Cowork **Global instructions** are account-level settings shared across every organization that a user belongs to. Anthropic's key encrypts them, as it does names, email addresses, profile pictures, and device names.

**"Nothing new can be kept outside our key."** Some searches, such as search boxes that look up projects, artifacts, or members by name, send the typed terms in the request URL, where logs outside your key might record them. Anthropic can also preserve specific records in three narrow cases.